**Q: I've been assuming Binder Gauntlet counts alanine as hydrophobic in all its hydrophobicity measures. Is that so?**

A: No. Alanine counts in one sequence descriptor and is deliberately excluded from the unbound surface share. The sequence-hydrophobicity descriptors are GRAVY (mean Kyte–Doolittle hydropathy), the longest run of A/F/I/L/M/V/W/Y, the highest mean hydropathy over any 7-residue window, the number of 7-residue windows with mean ≥ 1.5, and the aromatic fraction (F, W, Y). The hydrophobic-surface descriptors start with the share of unbound surface carried by F/I/L/M/V/W/Y, without alanine. They also include the largest hydrophobic surface region, both unbound and with interface residues removed, and the hydrophobic share of the surface left exposed in the complex.